**Getting the newest Claude Code release**

For the most recent release of Claude Code, no channel or version needs to be specified; only the command differs by shell. In a Windows CMD prompt, use this line:

```batch
curl -fsSL https://claude.ai/install.cmd -o install.cmd && install.cmd && del install.cmd
```

PowerShell users on Windows run this one instead:

```powershell
irm https://claude.ai/install.ps1 | iex
```

On a Mac, a Linux machine, or inside WSL, pipe the shell script to bash:

```bash
curl -fsSL https://claude.ai/install.sh | bash
```

All three invoke the Claude Code native installer, whose default target is the latest version.